The AI Lawyer plugin for Claude comes with five skills, each covering one kind of task and each described with a note on when to use it. Their names are case-organization, contract-review, document-drafting, get-started and legal-research. The Claude marketplace listing shows them under "What's included", alongside the AI Lawyer connector that connects to mcp.ailawyer.pro.